**What is Computer Use?**

*New here. I keep seeing "Computer Use" capitalized next to Claude's name. Is it a model? A single command? Something else?*

It's neither a model nor a single command. Computer Use is a collection of tools, built by Anthropic, that allows Claude to interact with a full desktop computer environment. The tools are what connect Claude to the desktop, and through them Claude can work with desktop applications and reach websites. It helps to keep it separate from Claude Code, another Anthropic application: Claude Code is a coding assistant that runs in your terminal, while Computer Use is the tool set for working in a desktop environment.